Picture a plumbing contractor whose new automation stops to ask permission before opening a file, before comparing figures, before writing a draft and before every email. He soon goes back to doing the job himself. The gotchas file of the build-agent skill, part of Anthropic's Small Business plugin, describes this failure as gating every step, where a gate is a pause for the owner's approval. A skill that asks nine times is slower than doing the task manually, so the owner stops running it. The file recommends gating the sends and the ambiguous judgment calls while reading, matching, computing and drafting run without interruption. Its example of a well-placed gate:

```
6 chase emails, one per carrier, USD 2,340 in discrepancies, from your address.
Send them?
```

The file's rule is "One gate, at the consequential moment."